**Where do I even start with `unauthorized_client` when refreshing a linked customer's token?**

Read `error_description` in the response, which usually names the cause. For a Linked billing refresh (Claude Platform OAuth, beta), typical causes are a missing default workspace or the `offline_access` scope no longer being on your app. The error revoked nothing, so fix the setting and send the same refresh token to `auth.claude.com` again.

One cause doesn't clear up that way. The operator service account is the account that your back end uses to bill linked customers and manage user profiles. If you changed or archived it, every refresh of a working token gets `unauthorized_client`, and resending can't help.